**The `admin_access` object**

`admin_access` appears inside `enforcement` when the Claude API's beta endpoint `GET /v1/organizations/ip_allowlist` reports an enforced allowlist (`type: "enabled"`). It says where people who manage the list may open its settings page from, where that page is available. With `type: "any_address"` they may open it from any address, and with `type: "listed_addresses_only"` they must use a listed address. The setting does not exempt API keys from the allowlist.

```json
"enforcement": {
  "admin_access": {
    "type": "any_address"
  },
  "type": "enabled"
}
```